The `serve` key in the `risk_detection` section switches risk detection, which flags risky agent sessions, on or off for a self-hosted Claude Managed Agents server. Left unset, the feature is on wherever the server can run it. The value `false` turns it off:

```yaml
risk_detection:
  serve: false
```

Writing `serve: true` by hand carries a startup risk. The server refuses to start if `retention_age` is under `672h`, if the file has a `mail` section where just one of `mail.username` and the password is set, or if the server is set up for several tenants.